`generateSignature(sdkKey, sdkSecret, meetingNumber, role)` is the Node.js server-side example in the Zoom plugin's Meeting SDK authorization reference. Using the `jsonwebtoken` package, it builds a payload of six claims and signs it with the SDK Secret under the `HS256` algorithm, returning a JWT (JSON Web Token) for the Zoom Meeting SDK.

```javascript
const jwt = require('jsonwebtoken');

function generateSignature(sdkKey, sdkSecret, meetingNumber, role) {
  const iat = Math.floor(Date.now() / 1000) - 7200; // 2 hours ago
  const exp = Math.floor(Date.now() / 1000) + 10;   // 10 seconds from now
  
  const payload = {
    sdkKey: sdkKey,
    mn: meetingNumber,
    role: role,
    iat: iat,
    exp: exp,
    tokenExp: exp
  };
  
  return jwt.sign(payload, sdkSecret, { algorithm: 'HS256' });
}
```